# Worked example: header rules for an outbound proxy in front of Claude Managed Agents

A platform team routes its Claude API traffic through an internal proxy that attaches headers, so the calling services don't set any. The proxy has to handle three kinds of traffic: Managed Agents calls (a beta API covering agents, environments, sessions, vaults, deployments and deployment runs), memory store calls, and Files or Skills calls.

**Step 1: headers that every request carries.** Each request needs an `anthropic-version` header, such as `2026-10-21`, and an API key. The key can travel as `x-api-key` or as `Authorization: Bearer <key>`. The team picks Bearer, which matches the SDK releases that send `2026-10-21`.

**Step 2: the beta header, chosen per family.**

| Request family | `anthropic-beta` value |
| --- | --- |
| Agents, environments, sessions, vaults, deployments, deployment runs | `managed-agents-2026-04-01` |
| Memory stores | `agent-memory-2026-07-22` |
| Files API, Skills API | none, because both are out of beta |

**Step 3: the rule in Python.**

```python
def headers_for(family, key):
    headers = {
        "anthropic-version": "2026-10-21",
        "Authorization": f"Bearer {key}",
    }
    if family == "memory_stores":
        headers["anthropic-beta"] = "agent-memory-2026-07-22"
    elif family not in ("files", "skills"):
        headers["anthropic-beta"] = "managed-agents-2026-04-01"
    return headers
```

The branches are exclusive on purpose. The memory value replaces the Managed Agents value, and a memory store request that carries both gets a 400 error.

**Step 4: callers that use an SDK.** The SDKs already set the right beta header: `managed-agents-2026-04-01` on the Managed Agents resources under `client.beta`, and `agent-memory-2026-07-22` on `client.beta.memory_stores.*`. For those callers the proxy should leave `anthropic-beta` alone. Appending the Managed Agents value to an SDK memory store request would put both values on it and cause the 400.